Priya leads a small platform team that tracks outages and pager rotations in incident.io. She already works with Claude during the day and wonders whether it could help with that side of her job too, from live incidents to the documents her team never finds time to write.

The Claude plugin marketplace on claude.com lists a plugin called incident.io for this purpose. Its listing says it "makes your agent fluent in incident.io" and names three areas. One is responding to incidents and investigating them. Another is working with on-call schedules and escalations. The last is authoring operational content, meaning the runbooks, skills, plugins and architecture docs that incident.io investigations draw on. Priya can install it with the "Add to Claude" button on the listing page.